**Q: After the overview, Claude posted a few close-up images with two panels each. How many of those does claude-tag-oncall allow, and how do I read the bottom panel?**

Those are the zooms of the time chart in Anthropic's claude-tag-oncall plugin. They cover at least the start-up and the single longest interval, number at most four, and otherwise come one per problem. Each zoom is one PNG with two panels on a shared x-axis. The top shows the lanes cropped to the range. The bottom is a waterfall of the steps inside it, like an APM trace viewer or a browser network panel. Each row is one step (a request, query, queue wait or retry attempt), sorted by start time, showing its duration and indented under the outer interval that brackets it.